**Each round of my eval changes something, sometimes the system prompt and sometimes the tools. Where do I record what a version changed and why, so it appears in the hillclimb report?**

Record it on the `Variant`, the object in a hillclimb/v2 `state.json` that represents one version under comparison. Its `id` is required, with values such as `"baseline"` or `"v1"`. You can optionally add `label`, `description`, `target` and `change_rationale`. The `target` takes one of `"system_prompt"`, `"skill"`, `"tools"` or `"code"`. The `change_rationale` is markdown, and the report renders it above that variant's diffs.

```json
{
  "id": "v1",
  "label": "Shorter prompt",
  "description": "Removed repeated instructions",
  "target": "system_prompt",
  "change_rationale": "The baseline stated **two rules** twice."
}
```